**Release Briefing: Zoom Meeting SDK for Unreal**

*For teams preparing to ship or update an Unreal application that embeds Zoom meetings.*

**Reference document.** This briefing draws on the Meeting SDK Unreal 5-Minute Preflight Runbook, found at `skills/meeting-sdk/unreal/RUNBOOK.md` in the partner-built Zoom plugin within Anthropic's knowledge-work-plugins repository. It is intended for use ahead of deep debugging. The skill does not require the file, because its entrypoint is `SKILL.md`, and the runbook stands beside it as a recommended operational convention.

**Two version risks.** The runbook raises versioning twice. First, the names used by the SDK and API can drift from one version to another, and a team should validate the current names against the docs or raw-docs before release. The places it gives for this include https://marketplacefront.zoom.us/sdk/meeting/unreal/MSDKUnrealSDKreferencedocs.html and the path `raw-docs/marketplacefront.zoom.us/sdk/meeting-sdk/unreal/`. Second, quarterly version enforcement windows should be checked again before release updates.

**Cleanup to confirm.** The build should leave the meeting and release SDK resources cleanly. During component or app teardown, it should also remove its listeners and subscriptions.

**Quick probes.** Three brief tests show whether the basic path works. In the first, init and auth must succeed before the application attempts to join or start a meeting. In the second, the join/start flow must run to completion once on the target platform without stale state. In the third, the core media controls, which are audio, video and share, must respond to the events expected of them.

**Suggested use.** A team can treat the name validation and the enforcement-window check as release tasks, since the runbook ties both to release timing, and can run the cleanup checks and probes whenever a problem appears and deeper debugging is being considered.